**Admin prompts on a Mac that three editors share**

An editing suite at a video studio has one Mac and three editors with standard accounts. Claude Desktop came from the `.pkg` of version 7.37095.0 or later in a third-party (3P) deployment. One update installed silently for Noor, and now the other two editors face a password prompt.

This is how Macs that several people use behave. After an update installs for one standard user, macOS asks the other standard users for an administrator's name and password before the next update installs. Entering the password widens the problem: after an administrator enters their name and password at that prompt, or after an update installs for an administrator, macOS asks every standard user. To avoid the prompt on such a Mac, IT stops automatic updates by setting `disableAutoUpdates` to `true` and deploys each version itself.